**`billing_policy` with `bill_to: "user_profile"`: add a log line (Claude API, Python SDK, Linked billing beta)**

`bill_to: "user_profile"` charges a Claude API request to the Claude organization linked to the user profile that the request names. It is part of Linked billing, which is in beta, and sending `billing_policy` requires the `user-profiles-billing-2026-10-01` beta header. The reply is an ordinary response with nothing about the payer, so your app writes its own log entry for each such request.

```python
import logging
import anthropic

client = anthropic.Anthropic()

profile_id = "uprof_01HV9Z"
logging.info("Sending request with bill_to=user_profile, profile=%s", profile_id)

message = client.beta.messages.create(
    model="claude-opus-5-6",
    max_tokens=1024,
    messages=[{"role": "user", "content": "Hello, Claude"}],
    betas=["user-profiles-billing-2026-10-01"],
    user_profile_id=profile_id,
    billing_policy={"type": "billing_policy", "bill_to": "user_profile"},
)
```